Rate limits on the Claude API are shared across all geos. An inference geo is the location setting for model inference, chosen with the `inference_geo` parameter on Claude 4.6 and later models, and only two exist: `"us"` for US-only infrastructure and `"global"` for any available geography. Neither value has its own rate limit, so US-only requests and globally routed requests count against the same limits. This is one of the current limitations of data residency.